The owner of a fabrication business keeps all her models in SolidWorks and asks whether Claude for Manufacturing can switch over to that when it finds no Fusion installation.

It cannot. The plugin reaches one CAD backend today, Fusion, and it has no fallback CAD backend. No connector currently reaches SolidWorks, Creo, NX or Inventor. A plant on any of those four runs the paths that need no CAD. In the `rfq-to-quote` skill, for example, when Fusion is not connected, a customer's STEP file can be read as text without CAD, labelled unverified, or a hand-entered feature list can be taken instead. The plugin's adapter is written so that a second CAD connector can be added later as an implementation, but for now her shop works without the CAD paths.